The first message of a new chat can determine whether Claude Haiku 5.5, Sonnet 5.5, or Opus 5.5 responds. Claude reads that opening message and settles on one of those three models, and it sets the effort level along with the model. This behavior belongs to the model router that Anthropic launched in beta for Claude Enterprise in December 2026, shown in the model picker as Auto.